**Which calls still need an answer once the connection is back?**

Your client has reconnected, and the Claude Managed Agents session is paused. Some custom tool calls need a decision, while others were approved before the drop and need just a result. Both kinds display `ask`, so tell them apart by finding your own confirmation among the session's events; where one exists, send the result alone. The calls to work through are named on the most recent `session.status_idle` event, in `stop_reason.event_ids`. Sessions with async tools are the exception, as the latest idle event can omit a waiting call.